Arca FDA, Trials & PubMed, a free plugin in the Claude marketplace for searching public regulatory, clinical and scientific records, provides four tools. Its listing names them as follows:

- `fetch_source_record`
- `list_datasets`
- `search_medical`
- `search_papers`

The plugin is also known as Arca Life Sciences, and these four tools are the full set shown on its marketplace page.